On a fitness analytics site, the exact figure behind each bar appears only while the pointer rests on it, and a click opens a different screen. A coaching app wants Claude to collect those figures.

The browser use tool on the Claude API (`browser_toolset_20260801`) has two members that move the pointer, and they differ in what they can aim at. `hover` takes `target: Target`, so it accepts a coordinate or a referenced element (one tagged like `[ref_2]` by `read_page`), and it moves over that target without clicking. `mouse_move` takes a `CoordinateTarget` and goes only to a coordinate.

An info icon that has a reference is a job for `hover`. A spot on the chart known only by position works with either member. Your application executes both calls in its own browser, and it may attach a screenshot `image` block to the result so Claude sees the tooltip.